**Q: So I went through my Agent Skill's test outputs and jotted things like "looks bad" and "meh" next to a few of them. Good enough to start improving the skill?**

Those notes won't give you anything to act on. Human feedback on Agent Skill eval outputs should be specific and actionable. "The chart is missing axis labels" names a defect that a revision can address, while "looks bad" does not. Go back through the outputs and rewrite each comment so that it states what is wrong. When you reach the iteration step, where you revise the skill and rerun the test cases, focus your improvements on the test cases that drew specific complaints.